**What is the Codesign plugin I keep seeing in the Claude marketplace, and what does it do for an AI agent?**

CoDesign, listed under the name "Codesign", is a plugin in the Claude marketplace on claude.com. Its listing says it gives AI agents such as Claude Code, Codex and PI a real design engine. The point of that engine, in the listing's words, is "genuine, editable designs, not flat images." A flat image is a finished picture. A design from CoDesign, by the listing's account, remains something that can be edited after the agent has produced it.